**Q: I saw "Medidata" in Claude's connector list. What is it, and is it something I install on my machine?**

The Medidata connector in Claude relies on Claude's ability to use remote connectors, so you switch it on from Claude's connector settings. Medidata is a leading provider of clinical trial solutions to the life sciences industry, and the connector lets Medidata customers connect Claude to their Medidata platform data.

It serves two goals. One is streamlining platform support, meaning getting answers about how Medidata's products work. The other is optimizing site selection for clinical trials, meaning deciding which sites are likely to meet a study's enrollment goals. The connector is aimed at people who already use the Medidata platform.